When a user needs a domain ontology for Timebase Atlas created from start to finish, the process described on the Claude marketplace begins with an interview. A plan of entity types, properties, data types and relationships follows, approval is obtained, and the planned elements are then written using the Atlas MCP tools. In the Timebase Atlas plugin, the component that runs this sequence is build-domain.